Not every application can switch to adaptive thinking when tool calls or `<thinking>` tags start showing up in the response text. One fix leaves the thinking setting untouched and changes the prompt. Search it for wording that tells the model not to think, and remove what you find, since that wording raises the chance of the tags. The advice covers two Claude API setups: Claude Sonnet 5.5 running with `"between_tools"`, and Claude Opus 5 running with thinking off through `"disabled"`.